An engineer at a shipping firm has a tool that takes an origin area and a destination area. He wants the load balancer to see both, so he labels one "Region" and the other "REGION", assuming the capitals keep them apart.

The label is `x-mcp-header`, the Model Context Protocol (MCP) extension from SEP-2243 (created 2026-02-04, Final) that marks a tool parameter to be mirrored into an `Mcp-Param-{Name}` header on the Streamable HTTP transport. Its names must be unique case-insensitively. A client MUST reject a tool definition in which two properties both carry `"x-mcp-header": "Region"`, and it MUST equally reject one that pairs `"Region"` with `"REGION"`. He needs names that differ in more than capitalization:

```
"x-mcp-header": "Origin"
"x-mcp-header": "Destination"
```

SEP-2243 records the accepted design, and authoritative requirements live in the current MCP specification.